**Getting the list of prompts an MCP server offers (Python)**

To see which prompts a Model Context Protocol (MCP) server provides, a Python client asks its session for them and unwraps the answer. The session call yields a result object, and the prompts themselves sit in that object's `prompts` attribute, so the client hands back `result.prompts` instead of the whole result. This logic lives in the client's `list_prompts` method, whose return type is a list of `types.Prompt`:

```python
async def list_prompts(self) -> list[types.Prompt]:
    result = await self.session().list_prompts()
    return result.prompts
```